"When did we last tidy the agent's memory, and did it work?" asks the manager of a property-maintenance dispatch tool. The developer didn't save any job IDs, and he doesn't need them. Each tidy-up was a dream, the research-preview Claude Managed Agents job that reorganizes a memory store, and dreams can be listed for the whole workspace. Results come newest first, which puts the latest run at the top. In Python:

```python
for listed_dream in client.beta.dreams.list(limit=20):
    print(listed_dream.id, listed_dream.status)
```

Pagination uses `limit`, which defaults to 20 and allows at most 100, together with the `page` cursor. Archived dreams are omitted by default. For a complete history, set `include_archived` to `true` (the name is `includeArchived` in Java and PHP, and `IncludeArchived` in C# and Go).